An independent IT consultant is about to sign a support agreement with a dental group. The summary she got from a friend commented on each clause in turn and raised nothing about how much she could owe if something went wrong, so she assumes there is a limit.

The contract-review skill in Anthropic's Small Business plugin is designed around this danger. Its gotchas file shows a bad review in which a contract has no liability cap and Claude analyzes only the clauses that are present. The user then signs thinking liability is limited when it isn't.

Instead, the skill tells Claude to treat absent-but-standard clauses as red flags and to label them explicitly "Missing." The file's good example opens like this:

```
🔴 Missing: No liability cap. This contract contains no limitation-of-liability
clause.
```

That label tells the consultant that the concern is a clause the agreement lacks.